A client that drives a Claude Managed Agents session can stop listening too early if it treats every pause as the end of the work. Pauses happen mid-turn: the agent may be between tools that it runs in parallel, it may need approval for a tool call (answered with `user.tool_confirmation`), or it may need the output of a custom tool that the client runs (answered with `user.custom_tool_result`). These temporary pauses appear on the stream as `session.status_idle`, the same event type that marks completion, so breaking on that type alone is a bug.